Switching an application to a different Claude model raises a question for any code that requests conversation summaries: does the new model allow it? Only supporting models can take an on-demand compaction request, a beta feature of the Claude API. The answer can be looked up programmatically. Query the Models API with the beta header `compact-2026-09-04`, find the model, and read `capabilities.compaction`, which C# and Go expose as `Capabilities.Compaction`.